**Naming a Claude build by who picks the next step**

Asking "who decides the next step?" identifies the kind of feature a developer is planning on Claude Platform. If Claude selects every following step and the tools for it, the feature is an agent. If the application's code issues the following request in a sequence fixed beforehand, the feature is a workflow. If no step follows at all, because the first answer from Claude is the finished output, the feature is a single request.